A documentation manager in Lyon wants a README summary that follows the team's style guide in `style.md` and is written in French. He doesn't want to add the language rule to the shared guide.

With Claude Code v2.1.283 or later, he can pass both append flags at once. `--append-system-prompt-file` adds a file's contents to the default system prompt, and `--append-system-prompt` adds inline text:

```bash
claude -p --append-system-prompt-file ./style.md --append-system-prompt "Always reply in French" "Summarize README.md"
```

The `-p` flag prints the response without interactive mode. Claude receives the default system prompt, then the contents of `style.md`, then a blank line, and finally `Always reply in French`.

Swapping the flags on the command line doesn't change that order. The file's contents come first even when `--append-system-prompt` is passed before `--append-system-prompt-file`.